**What decides which version byte a new Access Transparency leaf gets? The contents of the event?**

The log's current state decides it. Each organization's transparency log (beta) writes one leaf version at a time. From the moment it starts writing a version, every new leaf uses that version until the log starts writing the next one, whether or not the event has any of that version's optional fields. Take `user_profile_id`, the optional field of version `0x02`. An `anthropic_access` event that lacks it is still stored with a leading `0x02` byte if the log is writing `0x02` at that point. Its JSON has the same 11 keys a version `0x01` leaf would have. Code that infers `0x01` from a missing `user_profile_id` will compute the wrong leaf hash for such events.